# International Entities Compared with Other Entities in the Compliance Tracker

Anthropic's entity-compliance skill, in the claude-for-legal corporate-legal plugin, records every registration in the same shape. Under each entity, a jurisdiction entry lists `state`, `qualification` (domestic or foreign), `qualified_date`, `agent_managed`, `local_agent` and its `filings`. International entities differ in how that entry is filled in and reported.

| Point | General handling | International handling |
|---|---|---|
| Defining the filings | The custom definition flow is used when the jurisdiction is missing from the reference table | The custom definition flow is always used |
| Who confirms | Registered agent or Secretary of State | Local filing agent or registered office agent, before the tracker is populated |
| `agent_managed` | `false` by default | `true` where a local agent handles compliance |
| Report mode | Listed by deadline status | Agent-managed entities are listed separately, without a calculated due date |

The custom definition flow is the routine in which Claude asks the user about a jurisdiction's filings and saves the answers in the tracker. The skill makes it mandatory abroad because international filings vary enormously by jurisdiction. Filing type, cadence and fee are the three things to confirm.

Two extra questions apply to international entities. One asks whether a local filing agent or registered office agent handles compliance. If so, the agent's name is noted, so that the tracker can flag when to follow up with that agent rather than calculate due dates independently. The other asks whether the entity must file group-level reports in the jurisdiction, such as country-by-country reporting, beneficial ownership registers or economic substance filings.

An entity flagged `agent_managed: true` appears in the report with a note to confirm its status with the local agent.